**Q: We're migrating a managed MCP server for Claude Desktop on 3P and need both a new `name` and a new `url`. Can I push them in one update?**

Avoid that, and stage the rollout. Before touching `name`, wait until every user has opened Claude Desktop 20.24353.0 or later at least once. Then make one of the two changes, and hold the second until every user has opened Claude Desktop with the first in place. Skipping these waits carries a risk: tools that a user turned off or blocked for that server can become available to Claude again. If you only want a different label, set `displayName` and keep `name` unchanged.